**Flag names disappear from `ant` credential messages**

Output that once read `--api-key / ANTHROPIC_API_KEY` now reads `ANTHROPIC_API_KEY` in version 2.0.0 of Anthropic's `ant` CLI, and `--auth-token / ANTHROPIC_AUTH_TOKEN` became `ANTHROPIC_AUTH_TOKEN`. That version also removes the `--api-key` and `--auth-token` flags themselves. Three places use the new wording: the note printed about multiple authentication sources, the first-run prompt of `ant apply`, and the output of `ant auth status`.